Nadia, a developer experience lead at a travel booking company, keeps a wiki page telling engineers which MCP servers to add to Claude Code by hand. New hires skip steps, and she wants the organization to supply those servers centrally.

Claude Code supports managed MCP servers, and there are two ways to get them to developers:

* Deploy a `managed-mcp.json` file.
* Provide the servers through the `managedMcpServers` key.

The `managed-mcp.json` file is deployed alongside any of the four delivery mechanisms for managed settings: server-managed settings, MDM or OS-level policy, a `managed-settings.json` file, or the Windows `HKCU` registry. Nadia's company already delivers Claude Code policy through MDM, and she doesn't have to change that. She either adds `managed-mcp.json` beside it or uses the `managedMcpServers` key.